**Q: My DELETE on a `draining` External Storage in the Claude API returned a 400. I assume an error means nothing changed?**

Don't assume that. On `draining` storage, a 400 from the beta Delete External Storage endpoint can mean that this very delete started a removal that can't be undone. To find out, get the storage:

```
GET /v1/organizations/external_storage/{external_storage_id}
```

Then read `status.removal_started`. If it is true, the removal has begun, and you finish it by deleting the storage again later:

```
DELETE /v1/organizations/external_storage/{external_storage_id}
```

The 400 shows that the call didn't erase the storage, but only `status.removal_started` shows whether an irreversible removal is under way.